Thirteen advisors are available to the two executors `claude-opus-4-8` and `claude-opus-4-7` in the Claude API's advisor tool (beta), which lets the executor model get a plan from an advisor model mid-generation. The count breaks down as six Mythos and Fable models (versions 5.2, 5.1, 5), five Opus models (5.6, 5.5, 5, 4.8, 4.7) and two Sonnet models (5.6, 5.5). Putting Claude Opus 4.6, Sonnet 5 or Haiku 5.5 in the advisor role for Claude Opus 4.8 or Opus 4.7 gives an invalid pair.